An AI code migration, as defined in Anthropic's July 16, 2026 guide "How Anthropic runs large-scale code migrations with Claude Code," uses AI agents to port a production codebase to a new language or framework. Engineers do not translate files by hand. They write migration rules and verification loops, and the agents then translate, compile, and test until the new code's behavior matches the original. Anthropic says this compresses multi-year projects into weeks.